The Video SDK Linux 5-Minute Preflight Runbook, in the Zoom plugin of Anthropic's knowledge-work-plugins repository, covers teardown and updates in step 5, "Confirm Cleanup + Upgrade Posture." A Zoom Video SDK app on Linux should leave or end the session and release its helper/client resources. It should remove listeners to avoid duplicate callbacks on rejoin. The step also says to re-check SDK version compatibility before deployment updates.